Dr. Okafor runs a small immunology lab and keeps hearing that she should "learn AI properly." She has poked at chatbots between experiments, but scattered tips from colleagues have not added up to a method, and she cannot spare a week for training.

AI Fluency for Scientists, a Claude Academy course currently in beta, fits her schedule. It is a structured program that teaches how to approach scientific work in an AI-fluent way. The whole course is 40 lessons and takes about 3 hours, so she could finish it across a few afternoons. One limit matters if she wants something to show her department: the course offers no completion badge. She would take it for the skills and the tools she builds along the way, not for a credential.